**Key takeaway of the Zoom plugin's Windows message loop guide**

The Windows message loop guide in the Zoom plugin's meeting-sdk skill (anthropics/knowledge-work-plugins) tells developers to always process Windows messages when waiting for Zoom Windows SDK callbacks. Its takeaways state "This is not optional" and add that the SDK will not work without it. The guide also advises testing callbacks to verify that the message loop is working, for example by logging inside one:

```cpp
void onAuthenticationReturn(AuthResult ret) {
    std::cout << "CALLBACK FIRED!" << std::endl;  // Does this ever print?
}
```